**Import and File endpoints of the Zoom Whiteboard API**

The File and Import tags of the Zoom Whiteboard API together cover whiteboard importing, with two operations each in the Zoom plugin's Whiteboard reference. File has one call that uploads a file for whiteboard import and one that downloads an imported whiteboard file. Import has one call that creates a new whiteboard by import and one that gets the import status for a task ID.

```
POST /whiteboards/files                           Upload file for whiteboard import
GET  /whiteboards/{whiteboardId}/files/{fileId}   Download Imported Whiteboard File
POST /whiteboards/import                          Create a new whiteboard by import
GET  /whiteboards/import/{taskId}/status          Get whiteboard import status
```